**Two fields called `content`, one inside the other**

A beekeeping sensor dashboard wants to display what Claude's shell commands printed, but its parser looks for the output on the result block itself and finds nothing. Bash results from Claude's code execution tool are nested. For the command `ls -la | head -5` (output shortened):

```json
{
  "type": "bash_code_execution_tool_result",
  "tool_use_id": "srvtoolu_01B3C4D5E6F7G8H9I0J1K2L3",
  "content": {
    "type": "bash_code_execution_result",
    "stdout": "total 24\n...",
    "stderr": "",
    "return_code": 0,
    "content": []
  }
}
```

The outer block supplies `tool_use_id`, which equals the `id` of the `server_tool_use` block that issued the command. Its `content` is an object of type `bash_code_execution_result`, and `stdout`, `stderr`, and `return_code` live there. The inner `content` is something else: a list of files the command left in `$OUTPUT_DIR`, the per-command output directory. A plain listing leaves none, so it is `[]`.